A student studying packaging cloned the claude-agent-sdk-python repository and wanted to find the code that changes version numbers and places the command-line tool inside the package. All release-related scripts for the Claude Agent SDK for Python live in `scripts/`, and there are four.

Two of them handle versions. `update_version.py` updates the SDK version in `pyproject.toml` and `_version.py`, while `update_cli_version.py` updates the CLI version in `_cli_version.py`.

The other two deal with the Claude Code CLI binary. `download_cli.py` downloads that binary for the current platform. `build_wheel.py` downloads the CLI binary, builds the wheel, and retags it with platform-specific tags. For the student's question about how a wheel gets its platform tag, `build_wheel.py` was the file to read.